Hoping to cut round trips, a developer at a car rental company plans to pull 2,000 desktop Claude conversations per call into a reporting table, and she wonders whether she must sort them afterward to show the latest first. Her data comes from the Compliance API's local session list, `GET /v1/compliance/apps/sessions/local`, which serves Claude Enterprise organizations and covers sessions run on users' machines.

The `limit` query parameter caps each response. It defaults to 100 and its maximum is 500, so `limit=500` is the largest batch she can request. Further batches come from passing `next_page` back as `page`.

A newest-first view needs no extra sorting. Results arrive in reverse chronological order by `created_at`, and sessions that share the same `created_at` are placed in a fixed server-side order. An oldest-first table is something her own code would have to produce.